`MeetingRecordingCtrlEventListener`, a template in the Zoom plugin's Windows Meeting SDK reference (Anthropic's knowledge-work-plugins repository), implements four handlers for recording privileges. `onRecordPrivilegeChanged(bool bCanRec)` logs the privilege as granted or revoked. `onRecordingPrivilegeRequestStatus(RequestRecPrivilegeStatus status)` logs the status of a recording privilege request, and `onLocalRecordingPrivilegeRequestStatus(RequestLocalRecordingStatus status)` does the same for a local recording request. `onLocalRecordingPrivilegeResponse(bool bAccept)` logs whether the local recording privilege was accepted or denied.

```cpp
void MeetingRecordingCtrlEventListener::onRecordPrivilegeChanged(bool bCanRec) {
    std::cout << "Recording privilege: " << (bCanRec ? "granted" : "revoked") << std::endl;
}
```